**Troubleshooting the Spend Limits API**

*Our Claude Console organization cannot use the endpoints.*
This is expected. The Spend Limits API serves Claude Enterprise organizations only and is unavailable to Claude Platform (Claude Console) organizations.

*We are on Claude Enterprise. Is anything else required?*
That depends on billing. A usage-based Enterprise plan needs no usage credits setup. A seat-based Enterprise plan must have usage credits switched on in claude.ai Organization settings. Look for a toggle named **Turn on usage credits** or **Enable extra usage**. If you are unable to turn it on, the primary owner, an organization owner or your Anthropic account team can help.

*We deleted a member's override and they now have no limit.*
A per-user override, created with `POST /v1/organizations/spend_limits`, holds a member at a specific limit regardless of inheritance. Deleting it hands the member back to whatever they inherit. If no inherited limit exists, deletion leaves them unlimited.

*A member has a limit that nobody set for them personally.*
Members without an override inherit one. It comes from their group if the organization uses group-based limits, from their seat tier, or from the organization-wide default. Call `GET /v1/organizations/spend_limits/effective` and read the `source` field on the member's row to see which level supplied it.

*I cannot find the methods in my SDK.*
They sit under the beta namespace, and casing varies. Python uses `client.beta.organization.spend_limits`, TypeScript `client.beta.organization.spendLimits`, and C# and Go `client.Beta.Organization.SpendLimits`. Java uses `client.beta().organization().spendLimits()`, Rust `client.beta().organization().spend_limits()`, and PHP `$client->beta->organization->spendLimits`. On the command line, run `ant beta:organization:spend-limits`.